**Leaving or stopping a self-paced loop in a background session**

Detaching from a Claude Code background session while its self-paced `/loop` continues, and stopping that loop outright, need different keys as of v2.1.295. At the idle prompt of the session you're attached to, two presses of `Ctrl+C` detach you and leave the loop's pending wakeup in place. To end the loop, press `Esc` there; the notice `Pending wakeup cancelled` appears. Older versions behaved differently: a loop could end silently on the first `Ctrl+C`, and one carried into the background with its session ignored `Esc`. This behavior is part of agent view's research preview.